**Q: Can Claude Desktop clean up old SSH and WSL Code sessions the same way it handles retention? We run a third-party deployment.**

Yes, with an opt-in setting. Claude Desktop v18.19841.1 (2026-12-01) added `codeSessionRetentionIncludeSshAndWsl` for third-party (3P) deployments, and it is off by default. When it's on, idle SSH and WSL sessions are deleted from the computer 7 days past the retention period set in `codeSessionRetentionDays`. If work is waiting or may still be running, the extra delay is usually 37 days instead.

Weigh two risks before you turn it on. The deletion has no undo, and it can end Claude Code on SSH hosts.